# The `store` block of the Claude apps gateway

A Claude apps gateway deployment is configured by one YAML file, conventionally `gateway.yaml`, and `store` is one of its five required sections. The block names the PostgreSQL database where the gateway keeps device grants and rate-limit counters.

Only `postgres_url` is mandatory. Its scheme may be `postgres://` or `postgresql://`, and it must name exactly one host; a comma-separated list of hosts is not accepted. The role the gateway connects as needs permission to create and alter tables on the target schema, because the gateway applies its own schema migrations when it boots and when it is upgraded.

Two optional fields replace the credentials in the URL. `username` overrides the user written in `postgres_url`. `password` takes precedence over any credential in the URL and may contain any characters. Putting the database credential in `password` is the recommended arrangement, since it keeps the credential out of the URL.

```yaml
store:
  postgres_url: ${POSTGRES_URL}
  username: gateway
  password: ${file:/var/run/secrets/postgres-password}
  max_connections: 5
```

Here `${POSTGRES_URL}` is read from an environment variable at boot, and `${file:...}` is replaced by the trimmed contents of the file at that absolute path.

The last field above, `max_connections`, is the size of the Postgres connection pool, and it applies to each replica separately. The example shows its default, `5`. When spend limits are enabled, every inference request costs the gateway a few database operations, so a dedicated database under load calls for a higher value. The increase has to stay within what the gateway's "Size the connection pool" guidance allows.